Keisha's notes for a tenant's eviction case have a one-word heading, "habitability," and a second dispute listed below it. She isn't sure how to turn those notes into something she can analyze.

The `memo` skill in the legal-clinic plugin of Anthropic's anthropics/claude-for-legal repository begins its workflow by framing issues. It tells Claude to draw the legal questions from the intake summary and case notes and to state each as a full question rather than a topic label. Its example replaces "habitability" with this: "Can the client assert a habitability defense to the eviction based on the broken heater, and if so, does it offset the rent owed?"

That question becomes the Issue in an IRAC block (Issue, Rule, Application, Conclusion). When a case has multiple issues, each gets its own IRAC block, so Keisha's second dispute would be handled separately.